**Q: When I message another Claude Code session that's busy, when does it see the message? I assumed it sits unread until I go type something there.**

You don't have to type anything in the receiving session for a delivered message to be read. Timing in Claude Code's cross-session messaging depends on what that session is doing. If it's in an active turn, the receiving Claude reads the message between tool calls. If it's idle, Claude Code starts a new turn with the message. This applies to messages that pass the receiving session's inbound controls, its own check on incoming messages. Those controls can instead hold a message, for instance until you approve it, or refuse it outright.